**Can a roster agent reach more sites than its coordinator?**

*Q: In my multiagent Claude Managed Agents setup, the coordinator has a tight allow-list. I assumed a roster agent's own `allowed_domains` would override it and open more sites. It doesn't seem to.*

It can't. A roster agent, one that the coordinator can call on, has its `web_search` and `web_fetch` bound by every list on the path to its thread at once: its own lists, the lists of every agent that called it, and the coordinator's current lists.

Allow-lists intersect and block-lists union. If the coordinator allows `example.com` and `arxiv.org` and the roster agent allows `arxiv.org` and `example.org`, only `arxiv.org` is reachable. A host blocked anywhere on the path stays blocked. A roster agent can therefore narrow access but never widen it.